**Q: What JSON do I need so Claude for Desktop on my Mac launches the C# weather MCP server? I was going to put `./weather` as the path.**

Use the project's absolute path in place of a relative one like `./weather`. On macOS or Linux, the C# weather server from the Model Context Protocol (MCP) tutorial is registered in `claude_desktop_config.json` like this:

```json
{
  "mcpServers": {
    "weather": {
      "command": "dotnet",
      "args": ["run", "--project", "/ABSOLUTE/PATH/TO/PROJECT", "--no-build"]
    }
  }
}
```

Swap `/ABSOLUTE/PATH/TO/PROJECT` for the full location of your project. The `command` is `dotnet`, and `args` holds four items in order: `run`, `--project`, the path, and `--no-build`. Save the file, then restart Claude for Desktop.